**Q: Is programmatic access just a setting any machine can use for Claude Platform MCP tunnels? I was going to use it from a spare server in the office.**

The machine has to qualify. MCP tunnels (research preview) give a host two ways to authenticate to the Tunnels API. The recommended one is programmatic access, where the setup component authenticates through Workload Identity Federation. That route works only when the host has an OIDC identity provider, for example a cloud VM metadata server or SPIFFE. The other way is manual provisioning, which skips programmatic access. If your spare server has no such identity provider, use the Docker Compose flow without programmatic access: you get the tunnel token from the Claude Console, generate a CA and server certificate yourself, and register the CA in the Console.